State-changing shipping actions can require approval when Claude works against a user's Shippo account. What allows this is a split in the Shippo connector for Claude: reading and writing are handled by different tools rather than a single one. The names of two of the connector's tools reflect that division, `shippo_read_execute_tool` on the read side and `shippo_write_execute_tool` on the write side. Shippo is multi-carrier shipping software.